**Timeline: the order in which an MCP tunnel's certificate files appear**

MCP tunnels, a research preview feature of Claude Platform, connect Claude to a private MCP server. The tunnel's proxy container terminates inner TLS using a certificate signed by a certificate authority (CA) under the developer's control. In the quickstart's local setup, the files arrive in this sequence.

**First, the CA.** A single `openssl req -x509 -newkey rsa:2048 -nodes` command produces `data/ca.key` and `data/ca.crt`. It carries `-days 3650 -subj "/CN=mcp-tunnel-ca"` and adds three extensions through `-addext`: `"basicConstraints=critical,CA:TRUE"`, `"keyUsage=critical,keyCertSign,cRLSign"` and `"subjectKeyIdentifier=hash"`.

**Second, the extension file** `data/tls.ext`, which the signing step reads. A `cat` heredoc writes it on macOS or Linux. In Windows PowerShell, a here-string is piped to `Set-Content -NoNewline -Encoding ascii`, the same technique used later for the sample server `hello_server.py`.

**Third, the server key and its request.** `openssl req` generates the RSA 2048 key `data/tls.key` and a certificate signing request (CSR) with the tunnel's domain as CN. The CSR lands in `/tmp/server.csr` on macOS or Linux and in `data/server.csr` on Windows.

**Fourth, the signature.** `openssl x509 -req` takes the CSR with `-CA data/ca.crt -CAkey data/ca.key -CAcreateserial -days 90 -extfile data/tls.ext` and writes `data/tls.crt`. This certificate is good for 90 days, far fewer than the CA's 3650.

**Fifth, on macOS or Linux,** `chmod 644 data/tls.key` ends the sequence.

**Where the results go.** The Claude Console is given `data/ca.crt`. The proxy config refers to the other pair by container path, `/data/tls.crt` for the certificate and `/data/tls.key` for the key.